Sharing a filesystem is different from sharing a conversation. Agents working in one session can all reach the same container and files, but a requirement the user gave the coordinator agent ten turns ago is invisible to a newly spawned subagent, which runs in its own context-isolated thread. Whatever the subagent needs must be written into the task itself: where the files are, which constraints apply and how to format its report. Self-contained tasks are a basic requirement of delegation in Claude Managed Agents multiagent sessions (beta).